When you want to report a Home Screen widget that Claude built for your iPhone or iPad, there are two ways to begin: tap it on the Home Screen while avoiding its buttons, or find and open it in Artifacts. From either starting point, the "···" menu holds the option you need, which is named "Report content." These custom widgets are a Claude for iOS beta on Pro, Max, and Ultra.